The command-development skill, version 0.2.0, is part of the plugin-dev plugin in Anthropic's claude-plugins-official GitHub repository. It gives guidance on creating slash commands for Claude Code, which are prompts stored as Markdown files. Its description says to use it when a user asks to "create a slash command", "add a command" or "organize commands", or needs help with command structure, YAML frontmatter fields, dynamic arguments, file references or bash execution. The description also covers interactive commands, including requests to "use AskUserQuestion in command".